Suppose a central IT team at a Claude Enterprise organization needs to open tickets with Anthropic's human support team. Access for additional users like these is granted by group: a Primary Owner or Owner goes to organization settings and designates the team in a group. The feature that uses those designated groups to route people to humans is Support contacts.